A university's course-catalog assistant has to read the main site plus every department's subdomain. The developer entered the address with `https://` in front and a path behind it, then wondered whether one entry would cover the departments too.

For a cloud environment in Claude Managed Agents (beta) with `limited` networking, each `allowed_hosts` entry is a bare hostname or a wildcard pattern. Leave out the URL scheme, the port and the path.

Matching is strict in both directions. `example.com` matches that exact host and misses `www.example.com`. `*.example.com` matches every subdomain but misses `example.com` itself. Covering the domain and all its subdomains therefore takes two entries, shown here in the Python SDK:

```python
environment = client.beta.environments.create(
    name="course-catalog",
    config={
        "type": "cloud",
        "networking": {
            "type": "limited",
            "allowed_hosts": ["example.com", "*.example.com"],
        },
    },
)
```

A sandbox request on port 80 or 443 to a host that is not allowed gets a 403 naming the blocked host.